**Four audiences for JAKALA's AI Factory**

JAKALA, a data and AI company in Milan, delivers its work through the AI Factory, a model that combines proprietary data infrastructure, in-house AI products, and production agents, with Claude as the reasoning engine. Anthropic's case study of JAKALA shows how the model met four different groups.

1. **Regulated enterprise clients.** JAKALA reaches Claude through Amazon Bedrock, Google Cloud Agent Platform, or the Claude Platform API, depending on the client's infrastructure. Marco Di Dio Roccazzella, Global Managing Director of the Data and AI Business Line, said that going through Bedrock or Google's Agent Platform let JAKALA inherit the AI procurement, security review, and data-governance controls that most enterprise clients had already settled around AWS or GCP. By his account, a process that historically took months in regulated verticals shrank to weeks.

2. **Marketing clients.** A luxury-cruise account, working with JAKALA's mix of Claude-based agents and human teams, reported "the feeling that our agency suddenly has the same operational tempo as our revenue management team."

3. **JAKALA's own teams.** Amedeo Guffanti, Global Managing Director of the Activation Business Line, said that teams initially afraid of automation ended up as its strongest advocates. The change came, he said, when they saw the shift in repetitive work producing "more interesting assignments, not fewer assignments."

4. **Private equity firms.** This use lies outside marketing activation. JAKALA has begun bringing the AI Factory into the private equity operations of Ardian, using Claude for due diligence and portfolio company management workflows, and further European private equity firms are now adopting it.